Does waiting for a compaction make it safe to edit `tools` or the system prompt on the Claude API? Anthropic tried it with requests that returned earlier thinking blocks to the model, placing the edit on the very first request following a token-threshold compaction. Those requests were still rejected with a 400 error, the one associated with the prefix check. The two models in that test were Claude Opus 5.5 and Claude Fable 5.2.